Halfway through a turn, a library-catalog agent on Claude Opus 5.6 returned `stop_reason: "refusal"`, because a safety classifier had stopped it. One search call in that response never ran. The developer wants to continue the chat with Anthropic's sample note but isn't sure where it belongs:

```text
Your response above was stopped by a safety classifier — this is not a tool or API error. The rest of it was withheld, and tool calls in it that had not finished did not run. Do not produce that content again, even reworded. Assume the stop was right. Tell the person that an automated safety check stopped the response and don't guess why it happened.
```

Placement depends on what the application kept. With the stopped response in the history, the note goes in a `user` message after it, and that message starts with an error `tool_result` block for each tool call that didn't run, here the one search. If none of the stopped response was kept, the note is added as a `text` block at the end of the last `user` message.